The Apply unified HIPAA configuration button, found in Organization settings > Data and privacy on Claude Enterprise plans, can appear grayed out. Check two things first: that you're the Primary Owner, and that your email address is verified. If the button is still grayed out after that, follow the message shown next to it, or contact your account team if you have one.